# One Campaign, Web First: Ordering in a Zoom Plugin Use Case

Among the partner-built plugins in the GitHub repository anthropics/knowledge-work-plugins is the Zoom plugin, which helps Claude users plan, build and debug Zoom integrations. Its use case "Virtual Agent Campaign Web and Mobile Wrapper" addresses a team that wants one Zoom Virtual Agent campaign strategy to serve its website and its native mobile wrappers alike. The use case gives two ordered lists, a skill chain and a typical flow, and both place the web ahead of mobile.

The skill chain is the sequence of plugin skills that the use case draws on. It begins with virtual-agent and continues to virtual-agent/web. Third comes a platform choice, either virtual-agent/android or virtual-agent/ios. The fourth and final skill is contact-center.

The typical flow is the sequence of implementation steps, and its first two steps concern the campaign and the website. The team configures campaign targeting and publishes the bot flow. It then validates how the campaign behaves on the web, working with campaign controls and event listeners.

Mobile enters at the third step of the flow, just as the mobile skills occupy the third position in the chain. At that step the same campaign URL is embedded in Android/iOS WebView containers, the components that display web content within a native app. The fourth step injects bridge handlers, which tie that content to the app, for exit, common commands and `support_handoff`.